**Dry runs and `--live` in `scripts/deploy_managed_agent.sh`**

`scripts/deploy_managed_agent.sh`, which deploys an agent from Anthropic's commerce-agents repository to Managed Agents, performs a dry run by default. It deploys only when `--live` is added. The script takes the agent's directory as an argument, for example `shopping-agent/managed-agents/shopping-agent` for the shopping agent.

```bash
# Dry run against a gateway (the default); add --live to deploy.
ANTHROPIC_API_URL=https://llm-gateway.internal.example \
  scripts/deploy_managed_agent.sh shopping-agent/managed-agents/shopping-agent
```